`anthropic::OptionExt` in the Claude API Rust SDK (beta) lets you hand an `Option` to the setter of a nullable field. Importing it makes two methods available, and they differ in how they treat `None`. With `.or_unset()`, `None` leaves the field out of the request. With `.or_null()`, `None` is sent as `null`, which often clears a stored value.

```rust
use anthropic::OptionExt;
```